**Procurement is negotiating a private offer while we plan our move to Claude Platform on AWS. In what order should things happen so we don't lose any discount?**

Complete the Claude Platform on AWS sign-up before the offer is accepted. Private-offer discounts apply from the moment of acceptance and are never retroactive, so any usage incurred before acceptance doesn't get the discount.

There's an extra step if you already hold an Amazon Bedrock private offer. In that case, contact your Anthropic or AWS account representative before you sign up, so that your discount applies from your first request on Claude Platform on AWS.